One hundred dollars a month is the Claude Platform API credit attached to one of the three Claude plans that gained monthly credits in Anthropic's October 7, 2026 changelog post. The $100 figure is half of the $200 that Ultra subscribers receive, and it belongs to the Claude Max plan.